**Letting Claude Code react to CI results, alerts, and chat messages**

Suppose a developer wants Claude to respond when a CI run reports its result, when a monitoring alert fires, or when a chat message comes in. Claude Code supports this by letting a Model Context Protocol (MCP) server send messages straight into the running session. A server that works this way is called a channel. Developers can pick from the officially supported channels, and those with other needs can build their own.